# Comparison: year-to-date usage for the Zoom Video SDK and Meeting SDK

The partner-built Zoom plugin in anthropics/knowledge-work-plugins includes a guide, "Minutes Calculation for Billing", with two functions for year-to-date (YTD) usage, meaning cumulative usage from the start of the year. Both request January through the current month in parallel with `Promise.all`. They differ in what they fetch and report.

| | `getYTDUsage()` | `getMeetingSDKYTDUsage()` |
|---|---|---|
| SDK | Video SDK | Meeting SDK, via the Reports API |
| Monthly helper | `calculateMonthlyUsage(year, month)` | `getDailyUsageSummary(year, month)` |
| Summed values | Sessions, participant-minutes | Meetings, minutes, participants |
| Estimated cost | Included in the YTD totals | Not returned |
| Monthly breakdown | Yes | Yes |
| Growth rates | Yes | Not returned |
| Averages | `averageMonthlyUsage` | `averageMonthly` for meetings, minutes and participants |

A participant-minute is one minute of one participant's time in a session. The Video SDK function accumulates it alongside the session count:

```javascript
acc.totalSessions += month.totalSessions;
acc.totalParticipantMinutes += month.totalParticipantMinutes;
```

The Meeting SDK function accumulates three counters:

```javascript
acc.totalMeetings += month.totalMeetings;
acc.totalMinutes += month.totalMinutes;
acc.totalParticipants += month.totalParticipants;
```

Only the Video SDK version computes month-over-month growth. It compares each month's participant-minutes (`curr`) with the month before (`prev`):

```javascript
growthRate: prev > 0 ? ((curr - prev) / prev * 100).toFixed(1) + '%' : 'N/A'
```

A rise from 20,000 to 25,000 participant-minutes is reported as `25.0%`, with one decimal and a percent sign. When the earlier month had zero usage, the entry reads `'N/A'`.